For humans and AI agents to pursue one goal together, the agent draws on capabilities that single-player AI lacks. It has its own identity, it keeps its own memory, and its context can be passed across the team or to other agents. Agents equipped this way are what the Claude Academy course Building Effective Human-Agent Teams terms multiplayer agents.